**Q: I assume the PR review crew just trusts its own report from the previous run, since it wrote it?**

No, it treats that report as untrusted. Each run of the claude-quickstarts pull request review crew saves its report as the artifact `crew-report`, kept for 30 days, and the mark check names that run. The job that wrote the report ran the pull request's code, so the next run is cautious with it. It checks each file's size and each finding's name, path and patch, and it runs the earlier tests only inside the sandbox. The earlier report can add findings, but it never lowers how many people must approve. With no earlier report, as on the first run or when the report is older than 30 days, the crew reviews the whole pull request.